**The Fable and Mythos Lines on the Claude API**

Claude Fable and Claude Mythos each have three served versions, 5, 5.1 and 5.2. A model ID is the string that an API request uses to name a model, and each of these versions has its own.

At the front of the Fable line is Claude Fable 5.2, `claude-fable-5-2`. When a developer asks for Claude's most capable or most powerful model, or simply says "fable", this is the ID to supply. Its Mythos counterpart is Claude Mythos 5.2, `claude-mythos-5-2`, the meaning of an unversioned "mythos". Only verified organizations can use Claude Mythos 5.2, and the alternative for all others is `claude-fable-5-2`.

One step back are Claude Fable 5.1 (`claude-fable-5-1`) and Claude Mythos 5.1 (`claude-mythos-5-1`). Both previous versions continue to be served. A new project should start from the matching 5.2 model: `claude-fable-5-2` in place of Fable 5.1, `claude-mythos-5-2` in place of Mythos 5.1.

Older again are Claude Fable 5 (`claude-fable-5`) and Claude Mythos 5 (`claude-mythos-5`). These also remain in service. For this pair the recommendation names a single model, `claude-fable-5-2`, as the preferred choice for new work.

Claude Mythos Preview, `claude-mythos-preview`, is deprecated on the Claude API, with a retirement date still to be announced. Its successor is `claude-mythos-5-2`, so a request for "mythos preview" resolves to Claude Mythos 5.2, subject to the same verified-organization condition.